A terminology specialist wants exported diagnoses to show both the wording extracted from the note and the standard code it was matched to. The clinical-note-extract skill (Anthropic's anthropics/healthcare repository) keeps both in its optional FHIR export.

Two pieces feed the result. One is the field's `value`, which the extraction worker read from the note. The other is the terminology check result from the validation step, which looks the value up through a connector and attaches `code`, `code_status` and `display`. The export combines them into `Condition.code` as a `CodeableConcept`:

```
{text: value, coding: [{system, code, display}]}
```

The extracted `value` goes into `text`, while the `coding` array holds an entry with `system`, `code` and `display`. The specialist can read the note's term and the coded form side by side in the same element.